A museum registrar named Tobias already has a set of instructions that Claude uses to help with loan paperwork. He wants to improve it and wonders whether he can go straight to rewriting.

Those instructions form a skill, a package that gives Claude specialized knowledge and workflows. The skill-creator guide, in the plugin-dev plugin of anthropics/claude-plugins-official, makes Step 1 of its process a clear understanding of concrete examples of how the skill will be used. It allows skipping that step only when the usage patterns are already clearly understood, and it says the step remains valuable even when working with an existing skill.

The examples can come from two places. Tobias can supply them directly, or they can be generated and then validated with his feedback. Unless he already knows clearly how colleagues use the skill, he starts with those examples.